**Q: Which Anthropic headers go on a request that lists a session thread's events for Claude Managed Agents on Amazon Bedrock?**

The List Session Thread Events endpoint defines two, and both are marked optional. `anthropic-version` takes a string, while `anthropic-beta` takes an array of AnthropicBeta values. Anthropic's reference example for `GET /anthropic/v1/sessions/{session_id}/threads/{thread_id}/events` sends both, with these values:

```bash
-H 'anthropic-version: 2026-10-21' \
-H 'anthropic-beta: managed-agents-2026-04-01'
```

The dates in the two values differ, so copy them carefully: the version is `2026-10-21`, and the beta value is `managed-agents-2026-04-01`. These headers are separate from authentication, which the same example handles through AWS SigV4 signing and an `x-amz-security-token` header.